**Extending agent guardrails and an audit trail to Claude**

Monitoring usage, enforcing policies, preventing data exfiltration, and meeting compliance requirements for Claude deployments can be handled with the same guardrails and audit trail applied to other AI agents. Onyx Security supplies these from its AI control plane, which covers agents in SaaS, cloud, endpoint, and code environments. The link to Claude is the Claude Compliance API, available to Claude Enterprise plans and Claude Platform customers, and the Onyx Security setup guide covers the connection.